**Q: I started my Claude Code slash command file with "This command will review your code for security issues." That's the right style, isn't it?**

No. The command-development skill in Anthropic's plugin-dev plugin uses that exact sentence as its incorrect example. When a user invokes `/command-name`, the content of the command's Markdown file becomes Claude's instructions. Commands are therefore written for agent consumption, as directives to Claude, and not as messages to the user. Your sentence tells the user what will happen but does not instruct Claude. The skill's correct version reads:

```markdown
Review this code for security vulnerabilities including:

- SQL injection
- XSS attacks
- Authentication issues

Provide specific line numbers and severity ratings.
```

This version tells Claude what to do, and the skill says always to use this approach.